**Recognizing a reply that could not fit the template**

Kenji, a research assistant in a marine biology lab, runs a script that turns field notes into records with set fields. He is moving it to Claude Opus 5.6 and wants to know how he can tell when a record could not be produced in the required form.

Claude Opus 5.6 and Claude Sonnet 5.6 use Structured Outputs v2, which no longer guarantees that a response matches the schema, meaning the structure the developer defined. When a response can't match, it ends with a new stop reason, the value that says why a response ended. That value is `schema_enforcement_failed`, and Kenji's script can look for it before saving a record. The signal differs on one platform. Anthropic's changelog entry of Dec 21, 2026 said that Amazon Bedrock returns a 400 error instead "for now," so a script running there would see that error.